**Q: I thought `/clear` in Claude Code trimmed the old stuff but kept the gist of the conversation. After I ran it, Claude had no idea what we'd been doing. Is that a bug?**

No, that is what the command does. `/clear` removes everything from the context, which is Claude's working memory in Claude Code, and starts from scratch with no memory of the previous session. No summary carries over.

The behavior you expected belongs to `/compact`, which summarizes the conversation up to that point and keeps a memory of earlier work, though it can lose details. Save `/clear` for when you want a complete reset, such as beginning a new feature. Anything Claude should remember across sessions goes in your CLAUDE.md file.